When Claude Code drops its connection to an MCP server that communicates over WebSocket and the calls running on that server all fail together, one oversized message may be responsible. Claude Code shuts the connection when it receives a message past its cap. The remedy lies with whoever maintains the server: put less data in each message so none exceeds the WebSocket message limit of 16 MiB.